A county public health director wants to know what Anthropic offers local agencies that handle patient records and residents' personal details, and whether the company will sign the usual health-privacy contract.

For most other government agencies, such as state and local ones handling PHI (protected health information) or PII (personally identifiable information), Anthropic offers a HIPAA-ready configuration. It is available to Claude Enterprise and API customers, and it includes the ability to sign a Business Associate Agreement (BAA). Her next step is to read Anthropic's three explainers: "Business Associate Agreements (BAA) for Commercial Customers" for BAA details, "HIPAA-ready Enterprise plans" for the plans, and "What Certifications has Anthropic obtained?" for an overview covering HIPAA, SOC 2, ISO 27001 and ISO 42001.